**"Using Haiku as a sub-agent" (Claude Cookbook)**

"Using Haiku as a sub-agent" is a Claude Cookbook recipe, published March 13, 2024, that divides a document analysis job between two Claude models through the Anthropic Python SDK. Claude Haiku 5.5 (`claude-haiku-5-5`) serves as the sub-agent, a helper model that extracts relevant information from one document. The sub-agent calls run concurrently over Apple's four quarterly financial statement PDFs for fiscal 2023, and their outputs are combined into one text. That text and the user's question then go to the more powerful Claude Opus 5.5 (`claude-opus-5-5`), which writes the final answer.